Two people on Aisha's marketing team wrote the same campaign summary last week, each assuming that it was theirs. Ownership on the team has always been settled by memory and hallway conversation. With AI agents about to join, Aisha worries that a third copy will start appearing.

Her concern matches one of the readiness checks in Claude Academy's course "Building Effective Human-Agent Teams." A team preparing for multiplayer AI, meaning agents taking part in the team's work, should write down who owns what. The reason given is that without role clarity, work gets duplicated.

Two details matter. The ownership has to be written down, and it has to include the agents as well as the people. Aisha's list should therefore name an owner for the campaign summary and state which tasks belong to each agent.